**Q: Can the Claude Desktop usage page show dollars instead of tokens? I saw cost once, but it vanished when I clicked on a person.**

It can. On the **Desktop usage** page for Claude Desktop third-party (Desktop 3P) deployments, switch the page from **Tokens** to **Cost** to show estimated cost in US dollars. This works when the usage reports for the chosen period include cost estimates.

What you noticed is expected: when you click a member's row to show only that member's usage, the page doesn't show cost. For per-member figures, click **Export**. The CSV file includes any estimated cost of each member who matches the table's search.